When a user wants a product photo shown from a new angle, in a different state or composed with other products, Claude should read `models/nano-banana-2.md` first and `references/multi-reference-pattern.md` second. A request for a talking-avatar clip, UGC video, promo, explainer or multi-segment ad takes another path: `pipelines/ugc-video.md`, followed by `models/seedance-2.0-r2v.md`. Both routes come from the job-type decision tree in the QuickDesign CLI skill, which ships in the `quickdesign` plugin of Anthropic's claude-plugins-community repository on GitHub.